Clearing tool use or clearing thinking from a Claude API conversation is allowed within a zero data retention arrangement, whether Legacy ZDR or EFS ZDR (Enterprise Frontier Safeguards, in beta), but it lies outside HIPAA readiness. These edits take effect in real time. The feature that performs them is called context editing, and a Messages API request to `/v1/messages` uses it through `context_management`.